**Side by side: MCP toolset settings in JSON and in Terraform**

In Claude Managed Agents (beta), an `mcp_toolset` controls the tools that a Model Context Protocol (MCP) server exposes to an agent. All of them are enabled by default. The toolset's `default_config` object and `configs` array narrow that set, and both can be written as JSON or, with the Terraform provider, inside the `tools` argument of an `anthropic_beta_agent` resource.

**Only selected tools on.** Set `default_config.enabled` to `false`, then enable tools by name.

```json
{
  "type": "mcp_toolset",
  "mcp_server_name": "github",
  "default_config": { "enabled": false },
  "configs": [{ "name": "get_issue", "enabled": true }]
}
```

```hcl
tools = [
  {
    mcp_toolset = {
      mcp_server_name = "github"
      default_config  = { enabled = false }
      configs = [
        { name = "get_issue", enabled = true },
      ]
    }
  },
]
```

**Selected tools off.** Leave out `default_config` and mark individual entries as disabled.

```json
{
  "type": "mcp_toolset",
  "mcp_server_name": "github",
  "configs": [{ "name": "delete_repository", "enabled": false }]
}
```

```hcl
tools = [
  {
    mcp_toolset = {
      mcp_server_name = "github"
      configs = [
        { name = "delete_repository", enabled = false },
      ]
    }
  },
]
```

JSON marks the entry with `"type": "mcp_toolset"`, while the HCL form nests the settings under an `mcp_toolset` key. The items inside `configs` follow one rule set: they accept only `name`, `enabled` and `permission_policy`, and `name` is the bare tool name that the server reports. They take no `type` field, which sets them apart from entries in the built-in agent toolset. The web settings available on `web_search` and `web_fetch` have no application to MCP tools either.